`max` is an effort level in Claude Code, where effort is the main control for how long Claude thinks and is changed with `/effort`. It is best saved for a hard problem that you want Claude to work through without you, such as hunting for a security vulnerability. It is a poor everyday setting: on ordinary tasks Claude tends to overthink at `max`, so the answer costs more and may be no better than what `high` would have produced.